A bootcamp instructor, Helena, is drafting a checklist so students try their Claude Code slash commands with more than one tidy input. She needs a concrete set of cases.

The argument test matrix in `testing-strategies.md`, from the command-development skill of the plugin-dev plugin (Anthropic's claude-plugins-official repository), lists six. `$1` and `$2` are placeholders for the first and second values typed after the command.

| Test Case | Command | Expected Result |
|---|---|---|
| No args | `/cmd` | Graceful handling or useful message |
| One arg | `/cmd arg1` | $1 substituted correctly |
| Two args | `/cmd arg1 arg2` | $1 and $2 substituted |
| Extra args | `/cmd a b c d` | All captured or extras ignored appropriately |
| Special chars | `/cmd "arg with spaces"` | Quotes handled correctly |
| Empty arg | `/cmd ""` | Empty string handled |

Students replace `/cmd` with their own command and compare each result with the last column.